Does the score fall when the component you plan to improve is removed? That question decides whether an eval is worth hill-climbing on for a Claude-powered app. If the number hardly moves with the component turned off, the eval measures something else, and edits to the component will stay invisible however good they are. Answering it takes a simple experiment: disable the mechanism, then re-run the eval and compare against the baseline.